# True or false: limits and signals in the Plugins API

These statements test common beliefs about the Plugins API, which Claude Enterprise organizations use to upload plugins and to validate marketplace content before connecting it.

**"A 60 MB file is fine everywhere, since the cap is 200 MB."** False. The 200 MB figures apply to plugin uploads, once for the request body and once for the uncompressed files in total. `validate_archive` returns `413` when the `archive` part or the declared body length exceeds 32 MB. Trim the archive, or validate the repository by URL.

**"I can add a form field with a build number to `validate_archive`."** False. The body must be `multipart/form-data` with a single `archive` part, sent as a file with a file name. A second field, a repeated part or a missing part yields `400`.

**"Naming a deleted branch in `ref` produces an HTTP error."** False. `validate_repository` succeeds with `valid: false`, and `manifest_error` reports that the branch was not found.

**"`main..dev` as a `ref` is refused."** True. A `ref` gets `400` if it contains `..`, is empty, runs past 255 characters, or uses characters outside ASCII letters, digits, `.`, `_`, `-`, `+` and `/`.

**"The 5,000-file and 1,000-plugin limits can change."** True. Anthropic can raise both the files-per-upload limit and the plugins-per-marketplace limit. The marketplace count includes plugins that the API does not list.

**"Seeing `marketplace_sync_plugin_not_scannable` proves that my organization scans plugins."** False. The report includes the warning whether or not scanning is on. It is an estimate that the files are too repetitive for the content scan, and a scan can end `errored` even when the warning never appeared.